A session going idle does not always mean the agent finished its answer. It may be stuck waiting for an approval (`requires_action`), in which case its output is a half-finished preamble, so the Slack × Claude Managed Agents bridge in anthropics/claude-quickstarts posts a warning that nobody can give that approval. Warnings likewise replace the reply for `budget_reached`, `refusal` and `retries_exhausted`, and the real reply goes out for `end_turn` alone. The bridge tells these cases apart by reading the idle event's `stop_reason`.